Spreadsheet upload is the fallback path for hours in the payroll-prep skill of Anthropic's Small Business plugin, and the skill calls it a common one because small crews run on paper, a shared sheet or a photo of a whiteboard. Claude is told to accept any reasonable layout and map it. The expected columns, however named, are employee name or ID; date; time in and time out; break minutes, or a flag that breaks are already deducted; hours, if already totaled; job, class or cost code, if tracked; and pay type (regular, PTO, holiday, unpaid).